**Q: Just set up Claude Tag in Slack. What do I need to allowlist or connect so Claude can search the web?**

Nothing. Web search works without a domain entry, without a connector, and without any change to the environment setting. Claude Tag uses Anthropic's built-in web search tool, and the search itself runs on Anthropic's servers, not inside the channel's sandbox. The layers that allow network access therefore don't come into play, and blocked domain entries don't govern web search either.

Opening a specific URL is a separate matter. Fetching a page from the sandbox counts as a network request, and its host does need to be allowed.